**Q: I timed config A of our Claude app on my laptop this morning and config B from a server after lunch. B looks faster. Can I log it as a win?**

Not from those runs. A latency difference in an eval hill-climb has to clear several noise rules. Interleave the configurations, alternating between A and B instead of timing one as a block and the other later. Keep the measuring client and the path fixed, so the laptop and the server can't be mixed. Run timed passes at a fixed concurrency, not a maxed-out one.

Redo the comparison under those conditions. If the gap still can't be separated from noise, record the outcome as "can't tell" instead of naming a winner.